A developer building a Model Context Protocol (MCP) client or server against specification 2026-07-28 can leave out components that the application has no use for. Authorization for HTTP-based transports, server features such as prompts, client features such as elicitation, and utilities such as argument completion are all optional: an implementation MAY add them as needed. Three parts cannot be skipped. Whatever else it includes, an implementation MUST support the base protocol, versioning and the message patterns.